**What a confirmation covers with Managed Agents async tools**

A confirmation of an async tool call in Claude Managed Agents covers the call's input and nothing more. It does not cover the files or the shell state that the call reads. Async tools let the agent call tools from scripts, so while one call waits for you, other calls can change files, the shell's working directory, and the shell's environment variables. Expect those to differ by the time you allow the call. Managed Agents is in beta, with the header `managed-agents-2026-04-01`.